Priya runs infrastructure for a logistics company. Her team keeps an encryption key in its own cloud key service, and she wants the company's Claude Workspaces to encrypt their data with it. The first step is telling the Claude API where that key lives.

The Create External Key endpoint, `POST /v1/organizations/external_keys`, does this. It creates a CMEK external key config, a record of the key's provider identity and auth coordinates, owned by the caller's organization. The one required body parameter is `provider_config`. The parameters `display_name`, `geo` and `user_profile_id` are optional, and so is the `anthropic-version` header. Priya omits `user_profile_id` because the key is her organization's own; a customer's key must include it.

```bash
curl https://api.anthropic.com/v1/organizations/external_keys \
    -H 'Content-Type: application/json' \
    -H 'anthropic-version: 2026-10-21' \
    -H "Authorization: Bearer $ANTHROPIC_API_KEY" \
    -d '{
          "provider_config": {
            "type": "aws",
            "kms_arn": "arn:aws:kms:us-east-1:111122223333:key/abcd1234-5678-90ab-cdef-000011112222"
          },
          "display_name": "prod-us-key"
        }'
```